**Why an agent can't install packages in a Kubernetes sandbox**

An agent that tries to install a package mid-session won't succeed if its sandbox is a pod started by Anthropic's Helm chart for self-hosted Claude Managed Agents, a beta feature. Two settings block the install: the root filesystem is read-only, and the sandbox runs as a non-root user. The agent works with what the image already holds, which in the published Alpine Linux image is `bash`, `curl`, `jq`, and the `ant` CLI. The chart that applies these settings is named `cma-sandboxes`.